The Idea stage, as Anthropic's Founder's Playbook frames it, is a series of four questions that a startup founder answers in roughly this order. First, is the problem real, specific and frequent enough to build around? Second, who exactly has it, and is that a market? Third, is anyone else solving it, and if so, how and how well? Fourth, what would a solution need to do to solve the problem, and does the founder's idea do that? The results add up to one ultimate question: "Is this worth building?"